**Q: I've used SketchUp for years and often begin from a reference picture. My understanding is that Claude can take an image as the starting point for a model, and that I don't have to type everything out. Is that correct?**

A: That's correct. After you set up the Trimble SketchUp connector for Claude, you can ask Claude to create a SketchUp model from text prompts, images or other inputs. Images are named explicitly as an accepted input, next to text prompts. Setup comes first, since the connector has to be in place before you make the request. The resulting model can be previewed in Claude or opened in SketchUp, where you can evaluate it, iterate on it or modify it manually.